**Q: Claude Design only generates layouts, right? I assume I can't get any kind of critique out of it.**

It does more than generate. In Claude Design, Anthropic's tool for making designs and prototypes by chatting with Claude, you can ask Claude to review a design and give feedback. It can look at accessibility, contrast ratios, information hierarchy, and general usability. For example, after it builds a signup form on the canvas, ask: "Review this form for contrast ratios and information hierarchy, and point out any usability problems." Think of Claude as a collaborator on the design who can both produce work and comment on it, then ask it to make the changes you agree with.